**IP allowlisting on agent, session, and vault endpoints**

IP allowlisting, in beta, causes covered endpoints to reject any request from an address that is not listed. For Claude Managed Agents (beta), those endpoints include the ones for agents, sessions, and vaults, and the rejection applies whether the request carries an API key or a Workload Identity Federation access token. A leaked key or token becomes much harder to use there. The feature fits organizations whose requests come from fixed public IP addresses they control. With Managed Agents it works only on the first-party Claude API.